**LMTY Skills: open source, right?**

Correct. The Claude marketplace listing for LMTY Skills says so in two words: "Open source." LMTY Skills is a plugin of AI skills for company and market research, listed in the marketplace under the name `competitive-skills-by-lmty`. According to that listing, the skills are for researching any company, tracking the movements of your market and competitors, preparing for competitive deals, and finding out what people say about you publicly.